**Starting a scheduled tagging run safely**

A scheduled job against the beta project tag endpoints of the Claude Admin API needs current information before it acts. Its first request should fetch the tag keys, and a `404` error on that request is the signal to halt rather than continue. Settings remembered from a previous run can be out of date; in particular, an owner may have flipped a key's setting since then, so the job must not persist `allow_any_value`. The opening call is List Project Tag Keys, `GET /project_tag_keys`.